**I'm new to Amazon Location Service, and honestly the part that worries me is getting authentication and the SDK wired up without making beginner mistakes. Am I right that the Claude plugin for it comes with reference material on that?**

You're right. The Amazon Location Service plugin in the Claude plugin marketplace includes reference documentation on three subjects: authentication setup, SDK integration patterns, and avoiding common pitfalls. Those line up with the three concerns you raised, namely authenticating, connecting the SDK to your application, and steering clear of frequent mistakes. This documentation is part of the plugin, which guides developers through integrating geospatial features such as maps, geocoding and routing into applications.